**Claude Agent SDK**

The Claude Agent SDK is Anthropic's software development kit for building AI agents that work autonomously. It is offered in two languages, Python and TypeScript. The quickstart demonstrates it with a code-repair agent: a developer sets up a project, creates a file containing buggy code, and runs an agent that reads the code, finds the bugs and fixes them, all without manual intervention.